**Q: I heard Anthropic did some kind of session with Netflix about AI agents. What is it and who presents it?**

It is a technical webinar titled "Scaling AI Agent Development at Netflix: Production Insights with Claude Sonnet 4.5", available on demand on claude.com. Netflix engineering leaders present it together with Anthropic's Applied AI team, and its subject is how Netflix scales AI-powered productivity across more than 3,000 developers. The featured speakers from Anthropic are Matt Bleifer (Product Manager) and Gagan Bhat (Applied AI). Netflix is represented by Eric Wendelin (Engineering Leader), Adam Berry (Staff Engineer) and Zee Waheed (AI Platform Team).